You may want to send a message to a Claude Managed Agents session, see what it does next, and answer a pending approval, all without leaving the command line. The `ant` CLI gained that ability on September 10, 2026. Live viewing, messaging, and allow-or-deny decisions on held tool calls arrived together in one command, `ant beta:sessions connect`, which was added in `ant` version 1.32.0.